REQUIRED and ADVISABLE are the two gap classes used by sweep mode in the policy-monitor skill of the privacy-legal plugin, published in Anthropic's anthropics/claude-for-legal repository. After approved practices are diffed against privacy policy commitments, each gap receives one label. REQUIRED marks a gap where the policy misrepresents current practice. ADVISABLE marks a gap where the policy is silent about the practice.